Promptfoo, the open-source LLM evaluation toolkit used in the Claude Cookbook guide "Classification with Claude," runs every prompt configuration against one shared test set of 68 insurance support tickets. Holding the examples constant keeps the comparison between configurations fair. Grading is automated: each predicted category is compared with the ticket's ground truth label, meaning its known correct category, and marked pass or fail.